**Who can reach the mock sign-in provider?**

*It all runs on my own machine, so surely only I can get a token from the mock login that ships with self-hosted Claude Managed Agents?*

Don't count on that. The mock sign-in provider, which stands in for single sign-on so that you can try the console on the Docker Compose stack, gives an administrator's token to anyone who reaches it. Two cases widen that group beyond you:

- On Docker Desktop, the sandbox containers where the agent's tools run can reach it.
- Under some Docker Engine releases before 28.3.3, machines on your network can reach it.

For that reason, run the mock provider with throwaway data only. The Compose stack as a whole is for development, not for production.